If your application's conversations keep getting close to the model's context window limit, you need a way to continue beyond it. The Claude API can do this by summarizing older portions of the exchange on the server, automatically. This capability is named server-side compaction, and it is the primary context management strategy for long-running conversations and agentic workflows. Check your model first: availability is beta, covering Claude Mythos Preview and Claude 4.6 and later models.